The `routines.md` template in Anthropic's oncall-kit repository, an unmaintained reference implementation for Claude-assisted on-call, sets an order for installing its routines, the standing instructions a human pastes into the incident channel. In its words: "Order matters: read-only routines first; paging last, after the shadow period." The shadow period is the stage in which Claude's alert diagnoses go to a review channel and are graded daily. Read-only routines in the kit include the weekly handoff and the morning sitrep.